Near the end of setting up a privacy assistant, a legal operations coordinator is pulled in because she is the one who knows how the team's folders are organized. She asks what details she should have ready.

Part 5 of the cold-start interview in Anthropic's privacy-legal plugin (claude-for-legal repository) is called "Outputs and policy document location" and takes 1 minute. It asks three questions:

- Where are completed privacy impact assessments (PIAs), data processing agreement (DPA) reviews and triage results saved? A folder path or shared drive location answers this.
- Where is the actual privacy policy document, the one published or shared with customers?
- Do output files follow a naming convention, such as `PIA_FeatureName_YYYY-MM-DD`, or is naming ad hoc?

The interview gives its reason up front: "I need to know where to look to keep your policy current." The folder path feeds the `/policy-monitor` skill.